While drafting a disaster-recovery checklist for a podcast network, an engineer lists "restore the database" as the only step for its show-notes agent. That plan would miss every uploaded transcript. With the Files API on self-hosted Claude Managed Agents (in preview), each file's contents live in the file store, the bucket or directory that the operator supplies. Database backups don't contain them, and the server applies no encryption to them. Both backing up and encrypting the store are the operator's tasks.

The checklist needs a warning for recovery drills, too. Only this one deployment should have access to the store. A second server running on a copy of the database, such as a staging server, can delete the files if it reaches the same store.